At an online furniture shop, a developer wired payment notifications, nightly jobs and background tasks to call the store's assistant directly. Two notifications landed together and set off rival runs, and after a server crash one order update vanished.

Both are failure modes that Anthropic's November 13, 2026 guide "Building always-on agents" identifies for direct calls: two events arriving at the same time can start competing runs, and a crash can lose an event entirely. Its remedy is the event inbox, a durable list that every event source writes to, so a single worker can start runs without losing or duplicating events. Always-on agents, which act without direct supervision, can be triggered by webhooks, scheduled tasks and background jobs, not only by user messages. Instead of calling the agent, each of the shop's sources would send its event to the inbox, where a worker picks it up.